**Q: I called `showRecordFunction` expecting it to start recording in my Zoom embed. Isn't that what it does?**

It only shows or hides the record button. In the Zoom Meeting SDK Web Client View, recording starts with `ZoomMtg.record({ record: true })` and stops when you pass `false`. Screen sharing has its own pair of methods in the Client View skill of the Zoom plugin for Claude (anthropics/knowledge-work-plugins): `ZoomMtg.startScreenShare({})` starts a screen share, and `ZoomMtg.shareSource({ source })` shares a specific source and is marked for Electron.

```javascript
ZoomMtg.record({ record: true }); // or false
ZoomMtg.showRecordFunction({ show: true });

ZoomMtg.startScreenShare({});
ZoomMtg.shareSource({ source }); // Electron
```